A senior analyst preparing for a committee meeting wants colleagues to see at a glance which assumptions give high or low share prices while still reading the exact figures. The initiating-coverage skill in Anthropic's anthropics/financial-services repository draws its DCF (discounted cash flow) sensitivity chart in Task 4 as a seaborn heatmap of `df`, the price-per-share table.

```python
sns.heatmap(df, annot=True, fmt='d', cmap='RdYlGn',
            cbar_kws={'label': 'Price per Share ($)'},
            linewidths=0.5, linecolor='white',
            ax=ax, vmin=35, vmax=95)
plt.yticks(rotation=0)
```

With `annot=True` and `fmt='d'`, every cell shows its integer price. The `RdYlGn` map colors cells on a red-yellow-green scale, and thin white lines divide them. The color range is fixed by `vmin` and `vmax`; 35 and 95 are the values used for the sample data. The final line keeps the y-axis labels horizontal.